The administrator of a university physics group wanted to decide centrally which remote machines and outside services researchers could reach from the Claude Science desktop app. She also hoped to switch off voice input and web lookups for everyone from the same screen.

Organization settings handle the first wish. They control connectors, skills, the sandbox network allowlist, SSH hosts, Modal, model endpoints, memory, and access to previously saved Claude Science work.

The second wish has no switch there: no organization setting exists for web search, dictation, or telemetry. Telemetry can be turned off another way, through device configuration on the computers that run the app.

Claude Science is now in Claude. Access to the standalone desktop app ended on December 16, 2026, and on January 8, 2027 for Enterprise; saved work isn't deleted but doesn't move automatically.